**Features that seem to disappear after moving from Claude Team to Enterprise**

If Claude in Chrome, skills, or code execution and file creation are unavailable after a Team to Enterprise migration, differing plan defaults may be the cause. With skills off, Skill creation and Skill sharing (public and within the organization) are off too, since they depend on it. The same default covers standalone Claude Design at claude.ai/design, plus Claude Design, Claude Slides and Claude Docs under Organization settings > Artifacts. All of these are default-off on Enterprise plans, so an admin should compare the configuration with the organization's preferences.